**Lead agent delegating to a subagent, both in files. Syntax?**

*Using `ant apply`. The reviewer already lives in `agents/reviewer.md`.*

List the reviewer's path under `multiagent.subagents.predefined_agents` in the lead's frontmatter. Here is `agents/lead.md`:

```markdown
---
name: Engineering lead
model: claude-opus-5-6
multiagent:
  type: multiagent_20261001
  subagents:
    type: enabled
    predefined_agents:
      - ./reviewer.md
---

You coordinate engineering work. Delegate code review to the reviewer.
```

`ant apply` replaces the path with the reviewer's real Claude API ID. Watch the version requirement: although the command has a minimum of `ant` CLI 1.30.0, a path in `multiagent.subagents.predefined_agents` needs 1.40.0 or later. The same 1.40.0 minimum applies to a path in `multiagent.workflows.predefined_agents`.